**Worked example: piloting a local forwarding proxy with Claude Desktop on 3P**

An administrator's upstream proxy asks for a password, which Claude Desktop on 3P cannot prompt for. She runs a forwarding proxy on port 8080 of each pilot device to handle authentication and wants to pin the app (1.44121.1 or later) to it.

Her bootstrap server is not an option for delivering the setting. The app takes `egressProxyUrl` and `egressProxyPacUrl` from an MDM profile, registry policy or local configuration file, and ignores them in a bootstrap response.

On a Linux workstation she adds the key beside the existing settings in `/etc/claude-desktop/managed-settings.json`:

```json
{
  "egressProxyUrl": "http://127.0.0.1:8080"
}
```

For a pilot Mac she reuses this JSON in a local configuration file, a format accepted on every platform. She keeps the `http://127.0.0.1:<port>` form deliberately. With `https://`, the loopback proxy would fail TLS verification inside the sandboxed shell, where the agent's commands execute, so those commands couldn't connect and a warning would be logged at sandbox start.

The Mac first shows no change. Its MDM profile contains `disableAutoUpdates`, one of the profile keys that make the app ignore both proxy keys in a local file, just as a profile or registry policy setting either proxy key would. She moves `egressProxyUrl` into the profile and relaunches the app.

As a last test she stops the forwarding proxy. Requests fail, which is the expected result: when the `egressProxyUrl` proxy is unreachable, Claude Desktop does not retry over a direct connection.